Builds are going red, and a site reliability engineer has six dashboards open with no plan for which to read first. She wants a sequence and a rule for when to quit digging.

The worked-example test-failures reference in Anthropic's On-Call Kit supplies both. It lists four first checks to run in order:

1. Scope it: look at failure rate by pipeline.
2. Build the timeline: find when the rate moved and what changed beforehand.
3. Run the silent-skip check if the report is "tests not running".
4. Read one failure honestly, using the full log.

The stopping rule is to stop when the timeline explains the symptom. She does not need to finish all four steps if an earlier one already accounts for what she sees. The file is fictional example content, intended to be replaced by a version drafted from a team's own incidents.